Glare, cropping and skew make a phone photo of a paper bill hard to read, so fields extracted with low confidence are to be expected from such photos rather than seen as unusual. The same handling extends to scanned PDFs, which are images despite their file format. Uploaded PDFs that are not scans allow clean extraction of text. This guidance on file types is written into ap-processor, the accounts-payable skill in the Small Business plugin from Anthropic.